Quarterly version enforcement windows should be checked again before a release update of a macOS app that uses the Zoom Meeting SDK. Teardown has its own duties: when a component or the app is torn down, its listeners and subscriptions are to be removed, and both leaving the meeting and releasing SDK resources should happen cleanly. The Zoom plugin for Claude groups these items as step 5, on cleanup and upgrade posture, in its Meeting SDK macOS 5-Minute Preflight Runbook.